**My shell exports `ANTHROPIC_BASE_URL` and that blocks Claude Code's server-managed settings. How do I get them back?**

Either delete the export from your shell, or set the variable to an empty string in the `env` block of your user settings:

```json
{
  "env": {
    "ANTHROPIC_BASE_URL": ""
  }
}
```

The user settings block works because Claude Code applies it ahead of the eligibility check for the fetch. Both fixes also cover an exported `CLAUDE_CODE_USE_*` provider variable.

Administrators of a Team or Enterprise organization who don't want enforcement to depend on users editing their shells should deliver the policy as endpoint-managed settings, which are deployed to devices through MDM profiles, registry policies or managed settings files.